Cogent is an applied AI lab that builds agents to automate critical enterprise security tasks. The startup uses Claude as the reasoning layer for those agents. They automate investigation, prioritization and remediation across the full vulnerability lifecycle. Anthropic includes Cogent among the founder stories in its Founder's Playbook, a guide to building an AI-native startup.